**Which HubSpot endpoint logs a call or stores a note?**

To create, list, read or update a call, email, meeting, note or task in HubSpot, a client uses the generic v3 object path `/crm/v3/objects/{type}` and fills in the type. The endpoint reference shipped with the `hubspot` plugin in anthropics/claude-tag-plugins gives the reason: these five record kinds, grouped under the name engagements, are CRM objects. Calls and notes, for example, live at the following paths:

```
/crm/v3/objects/calls
/crm/v3/objects/notes
```